# Scenario: An Agent That Repairs Stale Links in a Documentation Folder

A maintainer has several hundred Markdown pages with outdated links and hands the job to Claude Managed Agents, Anthropic's beta harness for running Claude autonomously in a sandbox. Here is how the work maps onto the platform.

**Setup.** The maintainer drives everything from the `ant` CLI. No header work is needed, because the CLI, like the SDK, sends the `managed-agents-2026-04-01` beta header on its own. Only raw HTTP callers add it by hand.

**Finding the links.** Glob and grep, two of the built-in file operations, locate the Markdown files in the sandbox and the URLs inside them. Read opens a page when more context is needed.

**Checking the targets.** Web fetch retrieves content from a URL, and web search looks for a page's new home. The maintainer only wants replacements from the project's own site, so an allowlist of domains restricts these tools. Restriction is optional, and a blocklist is the alternative when only certain domains should be excluded.

**Making changes.** Edit updates the links in existing pages, and write creates a summary file.

**Verifying.** The Bash tool runs the site's build command as a shell command in the sandbox.

**Tidying up.** The session's transcript persists until it is deleted. Once the fixes are merged, the maintainer deletes the session through the API, which is allowed at any time. The pages uploaded at the start need their own separate deletion, also through the API.